**How do I turn on customer-managed keys for Claude?**

There are two steps. First, ask your Anthropic account team for access to customer-managed encryption keys (CMEK) on the Claude Platform, since the feature is available to eligible organizations. Once access is granted, an admin attaches a key to each workspace. The admin can do that in the Claude Console or programmatically with the Admin API. The key itself is one your organization owns in its cloud key management service, either AWS KMS or Google Cloud KMS, and it encrypts certain data at rest.